Upgrading from one version 5 Opus model to another changes neither the context window nor the output cap, since 1M tokens and 128K tokens apply to all three Active models. Each is selected on the Claude API by its own alias, the short recommended model ID. To reach Claude Opus 5, send `claude-opus-5`. Claude Opus 5.5 takes `claude-opus-5-5`, and the highest-numbered version, Claude Opus 5.6, takes `claude-opus-5-6`. None of them has a dated full ID listed, and a guessed ID results in an API error.